# How Claude Code Security activity appears in the compliance feed

The Compliance API endpoint `GET /v1/compliance/activities` returns a paginated list of activities for the authenticated tenant, and each activity has a type that the `activity_types[]` parameter can filter on. Claude Code Security types describe several different objects, from the whole organization down to one finding.

At the organization level, `claude_code_security_center_config_updated` marks Security Center scanning being enabled or disabled for an org.

A scan project has a broader type, `claude_code_security_scan_project_updated`. It covers a project being created, archived, unarchived or migrated to a new product experience. The same type is used when a user pauses or unpauses the project's scheduled scanning, lifts a billing pause on it, or changes its settings.

The recurring schedule is tracked apart from the project. Setting or replacing it yields `claude_code_security_scan_schedule_updated`, and deleting it yields `claude_code_security_scan_schedule_deleted`.

Scans themselves have three types. A scan that starts is `claude_code_security_scan_created`. Cancelling a project's in-flight scans is `claude_code_security_scan_cancelled`. When one run is archived, unarchived or resumed after a billing pause, the type is `claude_code_security_scan_run_updated`.

Vulnerability findings come last. A finding that is dismissed, restored, marked fixed or reopened produces `claude_code_security_vulnerability_updated`, and one that is permanently deleted produces `claude_code_security_vulnerability_deleted`. Creating a Claude Code remediation session for a finding is recorded as `claude_code_security_vulnerability_fix_session_created`.

A billing pause can therefore show up at two levels: lifting it on a project is a project update, while resuming a single run after it is a run update.